Mantic, a forecasting listing in the Claude marketplace that can be added to Claude, names five tools for dashboards and search:

```
list_dashboards
add_question_to_dashboard
remove_question_from_dashboard
search_dashboard_questions
search
```

According to its listing, Mantic helps users find forecasting questions and explore curated dashboards. These five tools are part of the 24 that the Mantic listing names.